# Decision guide: what to change when a PeakVI run disappoints

PeakVI models scATAC-seq data, in which each peak is open or closed in each cell. The decisions below follow the PeakVI reference in the scvi-tools skill of Anthropic's bio-research plugin.

**First, know what preprocessing already did.** If the data went through the reference's pipeline function, `analyze_scatac`, these lines have run:

```python
sc.pp.calculate_qc_metrics(adata, inplace=True)
adata = adata[adata.obs['n_genes_by_counts'] > 500].copy()
sc.pp.filter_genes(adata, min_cells=10)

adata.X = (adata.X > 0).astype(np.float32)

if adata.n_vars > n_top_peaks:
    peak_accessibility = np.array(adata.X.sum(axis=0)).flatten()
    top_peaks = np.argsort(peak_accessibility)[-n_top_peaks:]
    adata = adata[:, top_peaks].copy()
```

Cells with 500 or fewer detected peaks are gone, as are peaks seen in under 10 cells. The matrix is binary, and it was trimmed to the most accessible peaks only if it exceeded `n_top_peaks`.

**Next, match the symptom to the reference's troubleshooting table.**

- If training is slow, the listed cause is too many peaks. Subset to the top 50k peaks.
- If a memory error appears, the cause is a large peak matrix. Use sparse format and reduce the peaks.
- If clustering is poor, too few of the peaks are informative. Use variable peaks, meaning peaks selected for high variance.
- If batch dominates the results, strong technical effects are responsible. Ensure that `batch_key`, the batch annotation column, is set.

**Finally, check whether RNA data is involved.** For multiome data, or for separate RNA and ATAC measurements from the same cells, the reference points to MultiVI for joint RNA+ATAC analysis or to the WNN (weighted nearest neighbors) approach. Labels can also be transferred from RNA to ATAC using a shared latent space.